The office manager at a dental equipment supplier, Priya, repeats the same billing chores every month. She asks a colleague whether an AI assistant could take over that routine work, and whether anything has to be in place first.

One thing does. The Claude marketplace listing for the Zoho Invoice MCP connector, which lets AI assistants manage invoicing and payment data in natural language, states: "With the required permissions, it can automate invoicing and related financial operations." The claim has two parts. The scope is invoicing plus the financial operations related to it, and the condition is that the connector has the permissions required. So before Priya counts on the Zoho Invoice connector to automate her monthly billing, she needs to make sure that those required permissions have been granted.